Writing "do not call any tools" into a custom summarization prompt is the usual fix when the Claude API's automatic compaction yields `content: null` because a tool was called in place of a summary. That prompt is passed through the `instructions` parameter of threshold compaction, a beta feature. One kind of conversation is excluded from this route: message threads, which do not take `instructions`.